**`joinSession`, `leaveSession`, `getSessionInfo` and `isInSession`**

`joinSession`, `leaveSession`, `getSessionInfo` and `isInSession` are the four session management methods of `IZoomVideoSDK`, the main interface of the Zoom Video SDK for Linux. `joinSession` accepts a `ZoomVideoSDKSessionContext` reference and, like `getSessionInfo()`, returns an `IZoomVideoSDKSession*`, the session information interface. `leaveSession` takes a bool named `end` and returns `ZoomVideoSDKErrors`. `isInSession()` returns a bool.

```cpp
// Session management
virtual IZoomVideoSDKSession* joinSession(ZoomVideoSDKSessionContext& params) = 0;
virtual ZoomVideoSDKErrors leaveSession(bool end) = 0;
virtual IZoomVideoSDKSession* getSessionInfo() = 0;
virtual bool isInSession() = 0;
```